Belonging to several groups on Claude Enterprise affects permissions and spending differently. Permissions combine, because roles in role-based access controls (RBAC) are additive: the user receives the union of what the groups allow, including access to surfaces such as Claude Cowork. For spending, either the higher or the lower group limit applies when two or more of the user's groups have a spend limit. That choice is made once for the whole organization with "Member limit from groups", located in Organization settings > Usage under Spending defaults.